Raj connects Claude Code to an MCP server for his ticketing system, and the server sometimes asks for input partway through a task. Since he configured his sessions to run without him, those requests get cancelled. On another machine, some actions are denied with no dialog explaining why.

Both effects can come from `permissions.denyInsteadOfPrompting`, the Claude Code setting (v2.1.319 or later) that denies calls which would otherwise wait on a prompt. It stops other requests for an answer too.

The server's question is an MCP elicitation request. With the setting on, Claude Code cancels it unless an `Elicitation` hook answers it, so Raj needs such a hook to supply the response.

The silent denials can involve the notice about billed classifier requests. Where that notice would open a dialog, Claude Code doesn't show it and denies the actions that need those requests.